`stop_reason` reaches a client of a Claude API stream inside the `message_delta` event, the event for message-level updates, which also contains usage. The similarly named `message_stop` event has a different job: it fires once, at the end, to signal that the message is complete. Python SDK code that uses `client.messages.stream()` can also read the value from the assembled message, as `response.stop_reason` after `response = stream.get_final_message()`.